**Sessions blocked from spawning: the alert and the fix**

*Some Claude Code sessions in our self-hosted environment just never get a runner. How do I get paged for that, and what do I do next?*

For sessions blocked from spawning, use the critical sample rule `ClaudeOrchestratorCircuitBroken`. It reads metrics from the orchestrator, the optional process that starts runners as sessions queue (self-hosted environments are in public beta on Team and Enterprise plans):

```yaml
- alert: ClaudeOrchestratorCircuitBroken
  expr: max by (namespace) (claude_code_self_hosted_orchestrator_queue_circuit_broken_sessions and on (instance) max_over_time(claude_code_self_hosted_orchestrator_connected[2m]) == 1) > 0
  for: 1m
  labels: {severity: critical}
```

Once it fires, read each session's error in the environment's **Activity** tab, fix the cause, then select **Retry**. A session stays blocked until an Owner retries it or a user sends it a new message, so the count can remain above zero after the fix.